**Which tunnel credential should clusters have in common?**

When you extend a Claude Enterprise MCP tunnel to another cluster, it is tempting to treat all credentials alike. The recommendation depends on what each one protects. If the concern is that revoking a credential must leave other installs of the tunnel stack connected, the answer is a distinct connect token for each install. If the concern is fitting a certificate authority (CA) replacement under the tunnel's maximum of two CAs, the answer is your own CA, shared between the clusters.